**If I make Claude Opus 5.6 work through the arithmetic before returning just a total, doesn't that blow up my token bill?**

No. In Anthropic's testing the increase in output tokens was very small, and errors dropped significantly.

The problem being fixed is specific: asked for only a number at `low` or `medium` effort, Claude Opus 5.6 occasionally skips steps and miscalculates. If your application depends on those number-only answers, put this in the system prompt:

```text
Before you give a number, work the calculation out step by step, in your thinking or with a tool, even when the user asks for the number only.
```

The working happens in the model's thinking or in a tool call. Make the system prompt change in new conversations only, because editing it mid-conversation can return a 400 error.